**Q: We moved Claude Desktop from Amazon Bedrock to Claude Platform on AWS and kept our model list, since it's all AWS anyway. The connection test now returns a 404 mentioning the model. Why?**

The model list is the thing to check. Claude Platform on AWS uses the same model IDs as the Claude API, and Amazon Bedrock IDs don't carry over. When Claude Desktop's connection test returns an HTTP 404 that names the model, verify that the ID is a Claude API model ID such as `claude-sonnet-5-5`.

After a move from Bedrock, replace every Bedrock model ID in your configuration with its Claude API counterpart. Some configuration key names still contain `Bedrock` because both providers share them, but that doesn't extend to model IDs.